**Q: If I set my Claude sheet to "Anyone with the link," my outside contractor can edit and comment without an account, right?**

No. In Claude Sheets (beta), "Anyone with the link" opens the sheet only for people signed in to Claude, and they can only view it.

Sheets start private to you. To share one, open it and click "Share." People you share it with who have "Can edit" access can work on it alongside you and Claude. Some options aren't available to people from outside your organization, and comments are one of them, so your contractor won't be able to add comments.